`phone:write:admin` is a Zoom classic OAuth scope described as "View and manage all users' phone information." That description appears in the classic OAuth scopes reference of the oauth skill in the Zoom plugin for Claude (`partner-built/zoom-plugin` in the GitHub repository anthropics/knowledge-work-plugins). The scope's associated APIs include Assign a phone number to a user, Update user's calling plan, Update a user's profile settings, Update multiple users' properties in batch, Post SMS message, Upload fax file and Delete a user's call history.